Claude Academy's example prompt for planning a literature review with Claude has four parts. It states the topic: the gut-brain axis and its role in mood disorders, specifically depression and anxiety. It lists sub-questions: mechanisms linking microbiome changes to mood regulation, evidence for probiotic interventions in clinical trials, and the role of inflammation and neurotransmitter production. It asks Claude, with PubMed connected, to search PubMed for the most relevant papers from the last 5 years. Finally, it requests a structured reading guide as a Word document with clear visual hierarchy, color-coding by study type, and space for notes.